**Filtering Anthropic SDK traces by agent or memory**

Someone searching OpenTelemetry traces for calls that touched a particular agent, memory store, or memory can filter on IDs that the Anthropic SDK adds to its request spans. Calls to agent methods record the agent in `gen_ai.agent.id`, and calls to memory store methods record the store in `gen_ai.memory.store.id`. For an individual memory, the attribute name uses the word "record": the memory methods write the memory ID to `gen_ai.memory.record.id`.